The booking site for a dog-grooming franchise is a PHP application on hosts that run SPIRE Agent. Its developer has seen Python and Go examples that fetch identity tokens in code and wonders whether PHP is left out.

The file-based method of Workload Identity Federation works in every Anthropic SDK language. Obtain a JWT-SVID, the workload's signed identity token, from the runtime's SPIFFE Workload API client or from `spire-agent api fetch jwt`. Write it to a file, and set `ANTHROPIC_IDENTITY_TOKEN_FILE` to that path:

```bash
spire-agent api fetch jwt \
  -audience https://api.anthropic.com \
  -socketPath /run/spire/sockets/agent.sock \
  -output json \
 | jq -r '.[0].svids[0].svid' > /var/run/secrets/anthropic.com/token
export ANTHROPIC_IDENTITY_TOKEN_FILE=/var/run/secrets/anthropic.com/token
```

Run the fetch as the user or process that the registration entry matches. Also set `ANTHROPIC_FEDERATION_RULE_ID`, `ANTHROPIC_ORGANIZATION_ID`, `ANTHROPIC_SERVICE_ACCOUNT_ID` and `ANTHROPIC_WORKSPACE_ID`. The PHP SDK reads the file on every token exchange, so it presents whichever SVID was written last when calling the Claude API.